Logging cost, timing and turn counts in the TypeScript Agent SDK doesn't require checking whether the result was a success or an error. Every result carries `uuid`, `session_id`, `duration_ms`, `duration_api_ms`, `is_error`, `num_turns`, `stop_reason` (a string or `null`), `total_cost_usd`, `usage`, `modelUsage` (keyed by model name) and `permission_denials`. These fields are required on both arms of the `SDKResultMessage` union.

```typescript
import { query } from "@anthropic-ai/claude-agent-sdk";

for await (const message of query({ prompt: "Hello" })) {
  if (message.type === "result") {
    console.log(message.num_turns, message.duration_ms, message.total_cost_usd);
  }
}
```